Every few turns, a greenhouse advisor needs the latest humidity reading in front of the model, and its chats with growers run long. Where should that line go?

Two placements keep the Claude API's prompt cache, the stored input that later requests read instead of writing again. One is a mid-conversation system message, a system instruction placed inside the conversation. The other is a status line at the end of the newest user turn.

On October 20, 2026, Anthropic measured both with 25 tokens of text on Claude Fable 5.1, Claude Opus 5.5, Claude Sonnet 5.5, and Claude Haiku 5.5 (Messages API, no tools, 5-minute cache). Each placement read all 101,000 cached tokens and wrote only the new text. The same 25 tokens in the system prompt rewrote the whole cache, so the advisor should leave its system prompt untouched.